**Q: Who is Nuro, and when did it start using Claude Code?**

Nuro is a physical AI company that is developing universal Level 4 autonomous driving technology. It adopted Claude Code in late 2025, and by March it was the most popular agentic coding tool at the company. Anthropic reported this in "Running auto mode in production," an article dated August 7, 2026, where Nuro is one of three companies profiled, alongside Gusto and Garner Health, for their use of auto mode. Auto mode is the Claude Code setting in which a classifier checks each action instead of the user approving every command.